# Code review: counting prompts under 200k tokens

A pull request adds this call to an existing job on the Claude API's legacy Messages usage report, `GET /v1/organizations/usage_report/messages`. Its stated goal is "all usage where the prompt is under 200k tokens."

```bash
curl -G https://api.anthropic.com/v1/organizations/usage_report/messages \
    -H 'anthropic-version: 2026-10-21' \
    -H "Authorization: Bearer $ANTHROPIC_API_KEY" \
    -d 'context_window[]=0-200k'
```

**Blocking: `starting_at` is missing.** It is required and must be an RFC 3339 timestamp. Time buckets starting on or after it are returned, each snapped to the start of a UTC minute, hour or day. `ending_at` is optional and returns only buckets that end before it.

**Blocking: the filter does not mean what the goal assumes.** `0-200k` and `200k-1M` name two classes and are not literal token ranges. Each request's prompt size is compared with the long-context boundary of its own model, the boundary that billing also uses. If a model's boundary lies below 200k, a prompt that exceeds it lands in `200k-1M`, and this filter drops it.

**Note for the job's readers.** The report falls back to 200k when it cannot determine a model's boundary. Usage stored before this classification took effect may keep its earlier value, at any `bucket_width`, until it expires. Billed amounts are unaffected.

**Suggestion.** Show both classes per model instead:

```bash
curl -G https://api.anthropic.com/v1/organizations/usage_report/messages \
    -H 'anthropic-version: 2026-10-21' \
    -H "Authorization: Bearer $ANTHROPIC_API_KEY" \
    -d 'starting_at=2025-08-01T00:00:00Z' \
    -d 'group_by[]=model' \
    -d 'group_by[]=context_window'
```

To narrow it later, the other optional array filters are `models[]`, `workspace_ids[]`, `api_key_ids[]`, `account_ids[]`, `service_account_ids[]`, `inference_geos[]`, `service_tiers[]` and `speeds[]`.